**Troubleshooting: four misreadings of "AI Fluency for creative work"**

The entries below correct mistaken assumptions that a learner might bring to the Claude Academy course "AI Fluency for creative work".

**"I use another assistant, so I can't practice along."**
Claude.ai appears in the course examples, but any AI assistant will work. The recommendation is simply to have access to an AI tool for hands-on practice.

**"If AI makes production cheap, questions about value fade away."**
The course teaches the reverse. Its Creative Value Lens names three dimensions of value (Creative Expression, Human Connection, and Distinctiveness), and these matter more as production constraints, the baseline costs of making work, come down. When baseline output costs little, what differentiates a piece is its purpose and whatever makes it specific.

**"The choice is binary: either I use AI or I don't."**
Delegation decisions commonly end in one of five outcomes. The line that separates them is not whether AI was touched at all, but whether AI-generated material shows up in the final work that the audience encounters. No AI shares its side of that line with Consultant and Tool Builder. Co-Creator and Medium are on the other side, where such material does appear.

**"Learning Delegation means learning to hand off as much as possible."**
Delegation is paired with Diligence in the outer loop, one of the AI Fluency Framework's Two Nested Loops. The Delegation-Diligence loop is used to work out when and how to apply AI to creative work. Alongside that, the course identifies common pitfalls of AI use in creative practice and trains learners to know when stepping back and not delegating is the better decision.